# Questions about default host access through a self-hosted Agent Proxy

**Can a Claude Code session behind the self-hosted Agent Proxy reach a host that none of our Claude Tag bundles allow?**

Yes. Bundles decide most of a session's reach, but some Anthropic hosts are open by default. Whether they are depends on your organization and on the kind of session.

**Which hosts are these?**

The default includes the following:

- `*.frame.claudeusercontent.com`, the Artifact host
- `code.claude.com`, the Claude Code documentation
- `claude.com/docs`, `claude.com/blog`, and `claude.com/resources/articles`

**Does the proxy attach a credential to those requests?**

No. It forwards them without adding one.

**Is the access read-only?**

Only in part. The three `claude.com` paths accept `GET` and `HEAD` requests over HTTPS. The Artifact host and `code.claude.com` have no such method limit by default, and a request to them can include a body.

**Does the Artifact host serve only our organization's pages?**

No. Pages published by people outside your organization are served from it as well.

**What happens if a bundle has a domain entry that limits one of these hosts?**

When the entry restricts methods or paths, the default no longer sets the access. Each session that the bundle applies to receives only what your bundles allow for that host.

**We blocked the Artifact host, so why is the Artifact tool still available?**

The host block and the tool are controlled separately. Turn the tool off by setting the environment variable `CLAUDE_CODE_DISABLE_ARTIFACT` to `1`. It goes on the runner, not on the proxy.